The capture guide of the `build-agent` skill, in Anthropic's Small Business plugin, lists five questions that it says produce the most useful answers when Claude asks an owner about the last time they did a task:

- "What did you open first?"
- "Where did that number come from?"
- "What would make you stop and think here?"
- "What went wrong the last time this went badly?"
- "What would you never want this to do on its own?"